A QA engineer for a restaurant reservation bot edited the system prompt of a saved chat and replayed it to Claude Haiku 5.5, with the beta header `thinking-binding-controls-2026-08-01` and `prefix_mismatch_behavior` unset. A 200 response came back with an empty array, and she is about to record that the edit was tolerated.

Her replay tests the Claude API's prefix check, which fails a thinking block when `system`, `tools`, or an earlier message changed after it was produced. Three results are possible:

* A 400 error saying `bound to a different conversation` means the request was rejected.
* A 200 response with `thinking_mismatch_allowed` entries in `input_transformations` means no error occurred, and each named block failed but reached Claude.
* A 200 response with an empty `input_transformations` array means no block failed, so nothing was learned.

She got the third result. Her next step is confirming that the chat holds a thinking block from Claude Haiku 5.5.